Exposure to public benchmark tasks in training, where it occurred, is an uneven influence. It can lift scores and shift costs, and the size of each effect can differ from one Claude model to another and from one setting to another. Anthropic attaches this warning to the measurements in its Claude Platform guide "Optimizing for cost and intelligence," where many benchmarks are public. The warning concerns a possibility: models might have seen the tasks.